**Refusing every automatic summary worked, until a request failed**

A machine learning engineer dislikes having her debugging conversations condensed, so she set Claude Code to refuse it every time. For most of the afternoon the session simply carried on. Then a request failed with a context-limit error.

Her script is a `PreCompact` hook on the `auto` matcher that always exits with code 2, which blocks compaction. The effect of blocking automatic compaction depends on when it fires. If compaction was triggered proactively, before the context limit, Claude Code skips it and the conversation continues uncompacted. If it was triggered to recover from a context-limit error that the API had already returned, the underlying error surfaces and the current request fails.

She saw the first case all afternoon and the second at the end. She changes the hook to block only while a marker file of her own exists.